Grace, an administrator at a publishing house on Claude Enterprise, needs to put one editor into a group from her terminal, without writing a program.

A single curl command to the Claude API's Add RBAC Group Member endpoint adds a User to an RBAC Group:

```bash
curl https://api.anthropic.com/v1/organizations/rbac_groups/$RBAC_GROUP_ID/members \
    -H 'Content-Type: application/json' \
    -H 'anthropic-version: 2026-10-21' \
    -H "Authorization: Bearer $ANTHROPIC_API_KEY" \
    -d '{
          "user_id": "user_01WxYzAbCdEfGhJkMnPqRsTu"
        }'
```

She sets `RBAC_GROUP_ID` to the group's ID and `ANTHROPIC_API_KEY` to her key, which travels as a Bearer token in the `Authorization` header. Then she swaps the sample `user_id` for the editor's User ID. The `anthropic-version` header is optional. The call works for Claude Enterprise organizations only, and not on groups provisioned by an identity provider (source type `"scim"`), whose membership the API cannot modify.